**What exactly does an "agent" object hold in Claude Managed Agents? Is it a running process?**

No, it is configuration. An Agent, managed through `/v1/agents`, is a persisted, versioned object that defines the capabilities and persona of your agent. It holds the model, the system prompt, the tools, the MCP servers and the skills.

Because it is persisted, a session can point to it by ID. The actual interaction takes place in a session (`/v1/sessions`), which pairs the agent with an environment and initial instructions. Think of the Agent as the stored description of who the agent is and what it can use, and of the session as the stateful exchange in which that description is put to work.